**Q: Surely the only way to find where my app is stuck waiting on Claude is to sprinkle timers through the code by hand?**

That isn't the only way. The Claude API skill has a command for this job, which you run in Claude Code:

```
/claude-api latency-optimize
```

It measures where your application waits for the Claude API, which is the question your timers were meant to answer. Note that this is a command for Claude Code, not a parameter you add to a Messages API request. Measurement is only part of what it does: the same command also tests changes that shorten the wait without lowering output quality.